Giving file tools access outside the working directory of a self-hosted Claude Managed Agents sandbox now means naming the directories in `allowed_roots`, which the SDK's `AgentToolContext` enforces. Older SDK worker code may instead carry an option that has since been dropped, and supplying it raises rather than being ignored. The option to remove from such code is `unrestricted_paths`.